Priya, a technical writer, added a folder of extra commands to her documentation plugin by writing `"commands": ["./extras/"]` in `plugin.json`. The new commands showed up, and all of her original ones vanished.

Claude Code treats `commands` as a key that replaces its default location. Once the manifest sets it, the default `commands/` directory is no longer scanned. Five other keys behave the same way: `agents`, `outputStyles`, `workflows`, `experimental.themes` and `experimental.monitors`.

To keep the default directory and load more alongside it, Priya names both explicitly:

```json
{
  "name": "docs-tools",
  "commands": ["./commands/", "./extras/"]
}
```

Now the files in `commands/` load because they are listed, and so do those in `extras/`. She should not assume that every key works like this, since `skills` adds to its default, while `hooks`, `mcpServers` and `lspServers` merge with theirs.